**How `validate_repository` accesses GitHub**

`validate_repository`, a plugin marketplace validation endpoint of the Claude Enterprise Plugins API, reads its repository anonymously. The same anonymous access applies, on both `validate_repository` and `validate_archive`, to any plugin source that is on GitHub but outside the marketplace repository. Consequently a private repository or a private plugin source is reported as not found. The report may also state that a GitHub sign-in is needed, using the code `marketplace_repo_sign_in_required`.